**Q: Curious what it takes to call Claude from client-side TypeScript with no back end, and what the catch is.**

A request sent directly from a browser is a cross-origin (CORS) request, and the Claude API accepts it only with this header:

```
anthropic-dangerous-direct-browser-access: true
```

The TypeScript SDK sends it when you set `dangerouslyAllowBrowser` to `true`. There are two catches. First, the key sits in the page's code, where anyone who uses the page can read it. Second, some organization and workspace settings, including legacy zero data retention (Legacy ZDR) and HIPAA readiness, block browser requests even with the header. The recommended design is to call the API from your own back end.